"The board discussed the matter" is the most discussion content allowed in action minutes, which otherwise cover just what was presented and the action taken. At the other end, a record of questions raised, information presented and factors the board weighed is a long-form narrative, where individuals are quoted only if the specific attribution has legal importance. Both definitions are given to Claude in the drafting notes of board-minutes, a skill in the corporate-legal plugin of Anthropic's claude-for-legal GitHub repository.